An Admin API key will not work for changing a service account's workspace role in the Claude API. The credential has to be an OAuth access token carrying the `org:admin` scope. Running `ant auth login --scope org:admin` produces one, and a workload identity federation rule is the other way to obtain it. The endpoint with this requirement is Update Service Account Workspace Member in the beta organization API, called as `POST /v1/organizations/workspaces/{workspace_id}/service_accounts/{service_account_id}`.